**How srt-proxy formats a decider-supplied credential**

`srt-proxy`, Anthropic Sandbox Runtime's standalone HTTP proxy, normally sends a credential from its decider process as a bearer token. The credential's class, named in the verdict's `cred` field, can change that:

```
Authorization: Bearer <value>
Authorization: Basic <value>
```

The first form is the default. The second is used for a class named in `--basic-credential-class`, and its value is the base64 of `user:password`. One further case is built in: a value of class `github` for `github.com` goes as HTTP Basic with the user `x-access-token`.